**If I turn server-side Auto mode checks off in Claude Desktop, is everything unchecked?**

No, though one category is. While `inferenceGatewayAutoModeServerChecks` is off in Claude Desktop on third-party (3P) with an LLM gateway, Manual shell commands in the Claude tab get no check at all. Other risky actions are still reviewed by a built-in check, which lasts until Anthropic ends it.

After the built-in check ends, apps ignore the off value for those other risky actions, so off no longer applies to them. The key, which when on sends session details so that your provider checks risky actions, is deprecated in favor of the **Allow Auto mode** setting.